A run whose result has no cost attached to it was dropped from one chart in Anthropic's Claude Platform cost-and-intelligence guide. That single run had been billed $10.91 USD, part of the $432.31 USD charged for all 60, which leaves 59 runs on the chart, each costed from per-request billing records. The chart in question is the cost-concentration chart for the WideSearch web-research benchmark.